**Q: One of my client-side tools returns a link with an API key in it, and web fetch won't retrieve it. Links from tool results normally work. Why not this one?**

Claude Platform's web fetch tool has a separate rule for credentials. Claude cannot fetch a URL that appears to contain a credential, such as an API key or a password, unless that credential appears in the system prompt or in the text of a user message. A client-side tool result counts as a place where URLs can come from, but it is not one of the two places that satisfy the credential exception. The restriction is one of the tool's safeguards against data exfiltration.